**Decision guide: judging urgency and scope from a supplier-caused flag**

In the claude-for-manufacturing plugin, `root-cause-capa` emits a supplier-caused flag and `supplier-quote-request` decides how to act on it. The flag's contract ties urgency and scope to a handful of questions.

**Has this problem happened before?** Read `recurrence`.
- With `recurrence_prior_capa_failed`, the problem returned after a closed CAPA (corrective and preventive action). The contract rates this as materially more serious than a first occurrence, and it changes the urgency of the consumer's response.
- With `no_searchable_history`, the skill degrades, meaning it continues while disclosing a gap. It states that history could not be searched, and it never treats the value as a first occurrence.

**Did nonconforming parts reach a customer?** Read `escape_occurred`. When it is `true`, a customer already has parts, which also changes the urgency.

**Is the implicated supplier the only qualified one?** If the part has exactly one qualified supplier and that supplier is the one named in the flag, single-source risk is the finding. According to the contract, it is usually more urgent than the sourcing package itself.

**Is the material lot known?** Read `lot_number`, which identifies the implicated lot. If it is absent, the skill degrades by widening the scope and explaining why the widening was needed. Narrowing the scope is never the response to a missing lot.

The two degrade cases allow the work to go ahead, each with an explicit statement: one that history could not be searched, the other of why the scope grew.